"Best Practices for Government: IT Modernization with Claude" is an Anthropic webinar available on demand. One of its featured speakers is Chris Tonjes, Chief Information Officer of the DC Department of Employment Services. The session's premise is that government teams deliver services people depend on, frequently using systems that are decades old. In the webinar, a government technology leader describes modernizing a legacy system with Claude, shares the lessons from that work, and explains how peer organizations can carry out similar modernization securely.